A supermarket chain's supplier-research assistant runs on Microsoft Foundry in two regions, one deployment hosted on Azure and one hosted on Anthropic. The team hopes to share a single configuration for letting Claude read supplier pages, ideally the newest one.

Support for web fetch tool versions on Microsoft Foundry depends on who hosts the deployment. Anthropic-hosted deployments support all versions, including the latest, `web_fetch_20260318`. Azure-hosted deployments support only the basic `web_fetch_20250910`. That version has no dynamic filtering (Claude trimming fetched content with code before it reaches the context window), no response inclusion and no cache bypass.

A shared configuration therefore has to use the basic version, written here as a Python tool entry:

```python
tools=[{"type": "web_fetch_20250910", "name": "web_fetch"}]
```

The alternative is to choose the version per deployment.